A helpdesk product stores the ID of each message so that its ticket history can point to the matching event. After the developer moved the customer's first message into the request that opens the conversation, the ID column for that message stayed blank.

In Claude Managed Agents, events passed through `initial_events` at session creation do receive server-assigned IDs, but the create response does not echo the events. Getting the IDs takes a read from the session's event list. In the Python SDK:

```python
session = client.beta.sessions.create(
    agent=AGENT_ID,
    environment_id=ENVIRONMENT_ID,
    initial_events=[
        {"type": "user.message", "content": [{"type": "text", "text": "My export is stuck."}]},
    ],
)
events = client.beta.sessions.events.list(session.id)
```

The events are persisted before the create call returns, so they are already stored when the list call is made. An app that never uses those IDs can skip the extra request.